# Worked example: calculating an MCP SDK's conformance pass rate

Conformance of a Model Context Protocol (MCP) SDK is measured with the test suite at github.com/modelcontextprotocol/conformance. Every official SDK runs that suite against its default branch and publishes the results. The rate that counts for tiers uses applicable required tests only, so the denominator needs trimming first.

Suppose an SDK that makes no claim of legacy support has 120 tests for the specification version it targets. All counts here are invented for illustration.

| Step | Removed | Left |
| - | - | - |
| Tests for the targeted spec version | | 120 |
| Marked pending or skipped | 6 | 114 |
| Experimental features | 8 | 106 |
| Legacy backward compatibility | 4 | 102 |
| Labeled `disputed` in the conformance repository | 2 | 100 |

With 85 of the remaining 100 passing, the rate is 85%. That clears the 80% needed for Tier 2 and misses the 100% needed for Tier 1.

Two exclusions are conditional. Had the SDK claimed legacy support, the 4 backward-compatibility tests would count. The 2 `disputed` tests are left out only until the dispute is resolved. Dropping the experimental tests matches the wider rule that no tier requires experimental features or protocol extensions such as Tasks and MCP Apps.

Sustained failures can also cost a tier. When existing conformance tests on the latest stable release fail continuously for 4 weeks, an SDK may be relegated. A Tier 1 SDK may fall to Tier 2 over any failing test, and a Tier 2 SDK may fall to Tier 3 if more than 20% of tests fail.